How far can a reviewer rely on the Microsoft Purview labels that Anthropic's Compliance API lists for a file? Only as a record of what was read from the file at upload, in a beta feature for Claude Enterprise. The file is the origin of the values, so an editor could have altered or deleted them beforehand. The list is capped at 16 labels, may omit some, and may hold none. All of these limits apply when `purview_sensitivity_labels` has the `type` value `found`.